The "Agents that remember" workshop from Code with Claude 2026 moves through three stages. First comes the problem, an amnesiac agent that retains nothing between sessions. Second is CMA Memory, described as a live store that the agent can use across sessions. Third is Dreaming, which consolidates past transcripts. The workshop sums up this progression with the tagline "Goldfish to colleague in 45 minutes."